**claude-automation-recommender: blocking edits to `.env` and lock files**

The claude-automation-recommender skill, from the claude-code-setup plugin, includes two protective rows in its quick reference of Claude Code hooks. If Claude finds `.env` files, it is told to recommend a hook that blocks `.env` edits. If it finds lock files, it is told to recommend a hook that blocks lock file edits. Hooks are commands that run automatically on Claude Code events, and the skill describes these two as PreToolUse hooks. Lock files it names include `package-lock.json`, `yarn.lock` and `Cargo.lock`.